Images sent to Claude Opus 4.7 might consume up to roughly 3x more image tokens than they did on prior models. The model's maximum resolution is 2,576 pixels on the long edge, up from 1,568, which benefits document analysis, screenshot understanding, and computer use. No beta header is involved, because the support applies automatically. The feature is named high-resolution image input.